**Troubleshooting: a project has disappeared from a Claude Enterprise organization**

**Symptom.** A project is gone, and the chats and artifacts that were in it are gone as well.

**Possible cause.** If the organization has set a custom retention period with the Enterprise plan's custom data retention controls, the project may have reached the end of that period. A project that does so is deleted as a whole, including every chat and artifact inside it.

**Check the timing.** A project's retention period is counted from the time it was last updated. Updates include creating a chat in the project and modifying the project knowledge base. Compare the date of the project's last update with the length of the project retention period to see whether the period had run out.

**Check the audit logs.** Every retention-related action and change on an Enterprise plan is tracked automatically in audit logs. The logs cover both data deletion events and changes to retention settings, so they let you look for the deletion and for any recent edit to the period. A recent edit matters because data that falls outside a newly saved period is deleted immediately.

**Can the project be restored?** No. Data past its retention period is permanently deleted and cannot be recovered.

**For the projects that remain.** Note when each one was last updated, because that date determines where it stands in the retention period.